A sector strategist distrusts performance tables in which one stock is measured from mid-February and its peers from the month's end. The Date Consistency Rule in the S&P Global plugin's `earnings-preview-single` skill (anthropics/financial-services) forbids that mismatch. Comparative stock returns (YTD %, 1-yr %, 30d %, 90d %) must use exactly the same start and end dates for all tickers.

After all price data is written to `prices.csv`, Claude is to identify the first trading date that appears in every ticker's data and use it as the common base date. The skill's example of what not to do is starting the subject from Feb 19 and peers from Feb 28. If one ticker's data starts later than the others, the first overlapping date is used for all calculations. The common base date is stated in the appendix for every return calculation.